**Code review: a route table for Anthropic Python SDK organization calls**

A pull request adds a table that labels log lines by mapping Anthropic Python SDK accessors under `client.organization` to HTTP routes. The author guessed the routes from the accessor names, and three of the four rows are wrong:

```python
ROUTES = {
    "analytics.apps.chat.projects.list": "GET /v1/organizations/analytics/apps/chat/projects",
    "spend_limits.increase_requests.list": "GET /v1/organizations/spend_limits/increase_requests",  # wrong
    "spend_limits.increase_requests.deny": "DELETE /v1/organizations/spend_limit_increase_requests/{spend_limit_increase_request_id}",  # wrong
    "rbac_groups.update": "PUT /v1/organizations/rbac_groups/{rbac_group_id}",  # wrong
}
```

**Row 1 is correct.** Chat project activity mirrors its accessor segment by segment, and the call returns `SyncPageCursor[AnalyticsProjectActivity]`.

**Row 2 needs a new path.** Spend limit increase requests are nested under `spend_limits` in Python only. The route is GET /v1/organizations/spend_limit_increase_requests, returning `SyncPageCursor[SpendLimitIncreaseRequest]`. Please add `retrieve(spend_limit_increase_request_id)` as well, which appends the ID to that path and returns `SpendLimitIncreaseRequest`.

**Row 3 has the wrong verb and lacks a suffix.** Denying is POST /v1/organizations/spend_limit_increase_requests/{spend_limit_increase_request_id}/deny, and it returns `SpendLimitIncreaseRequest`. Its counterpart, `approve`, sends a POST to the `/approve` path and returns `IncreaseRequestApproveResponse`.

**Row 4 should use POST.** For RBAC (role-based access control) groups, `update(rbac_group_id, **params)` is POST /v1/organizations/rbac_groups/{rbac_group_id}. That path also serves `retrieve(rbac_group_id)` with GET and `delete(rbac_group_id)` with DELETE. `create(**params)` is POST /v1/organizations/rbac_groups, and `list(**params)` is the GET that returns `SyncPageCursor[RBACGroup]`. If the table later records return types, create, retrieve and update give `RBACGroup`, and delete gives `DeletedRBACGroup`.